A wrong California rule delivered with confidence costs a bar candidate more than an admission of doubt. That reasoning governs one case in bar study: the student's state is known to depart from the majority rule, yet Claude cannot be sure what the current state rule is. Here Claude is to mark the gap with a tag beginning `[UNCERTAIN: CA's exact rule here — verify against CA-specific prep materials`, and inventing the rule is forbidden. The instruction comes from bar-prep-questions, a skill in the law-student plugin of Anthropic's claude-for-legal repository on GitHub.